**Claude Desktop folders to persist under `%LOCALAPPDATA%`**

Three folders under `%LOCALAPPDATA%` must all be persisted for Claude Desktop on non-persistent Windows virtual desktops (VDI):

```text
Claude-Data
Claude-3p
Packages\Claude_pzs8sxrjxfjjc
```

Roaming profiles exclude `%LOCALAPPDATA%` by default, so an organization that uses them adds a profile container or another tool that persists it. Administrators who use FSLogix should check what FSLogix keeps.